`GET /v1/skills/{skill_id}/versions/{version}/content` downloads a skill version on Claude Platform. Its path has two placeholders, `skill_id` for the Skill and `version` for the version being downloaded. The endpoint is part of Agent Skills, the feature that packages instructions, metadata and optional resources for Claude. Microsoft Foundry does not support this endpoint, even though Agent Skills are available there through the Messages API on Hosted on Anthropic deployments.